A head of application security at a software company on Claude Enterprise sent out a survey asking teams which agents, plugins and add-ons they use with Claude. Half the teams never replied.

Two integrations built on the Claude Compliance API produce an inventory. aizome discovers how Claude is used across an organization: users, agents, projects, skills, MCP (Model Context Protocol) servers and connectors. It surfaces governance risks and produces audit reports. Apiiro uses the Compliance API activity feed to show the AI coding agents, MCP servers, skills and plugins active across the organization, and correlates that activity with its software supply chain risk model to surface unsafe or unauthorized components.

Apiiro matches her interest in coding tools, and aizome also lists users, projects and connectors. Setup begins when the Primary Owner, the only role that can, enables the Compliance API and an access key is created.